Requests that send a manual thinking budget through `budget_tokens` continue to work on three models that also support adaptive thinking: Claude Opus 4.6, Claude Sonnet 4.6, and Claude Mythos Preview. The Claude API calls this budget-based mode extended thinking. Its deprecation applies to Claude Opus 4.6 and Claude Sonnet 4.6, while the advice to consider a switch to `thinking: {type: "adaptive"}` covers Claude Mythos Preview as well.